`CLAUDE_CODE_PLUGIN_GIT_TIMEOUT_MS` is the Claude Code environment variable that sets the timeout for cloning or refreshing a plugin marketplace. It takes milliseconds and defaults to 120000, or two minutes. Increase the value for large repositories or slow network connections. The example below raises the timeout to five minutes for the current terminal session.

```bash
export CLAUDE_CODE_PLUGIN_GIT_TIMEOUT_MS="300000"
claude
```